Priya has just become engineering lead at a logistics startup, and three requests land in her first week. One developer wants a personal theme, the backend team wants shared rules for its repository, and IT wants settings for the whole company. She needs to know where each belongs in Claude Code.

Claude Code saves settings in three places, and its documentation has an example file for each:

- A developer's own preferences go in `~/.claude/settings.json`.
- A team's settings go in `.claude/settings.json`, committed to the repository.
- An organization's settings go in `managed-settings.json`.

Priya can copy an example, keep the keys she wants and change the values. Each example is a plausible file that shows the shape for that reader, and none of them is a recommended baseline. The settings reference lists each key's type, its default and where it can be set.